**Code execution: container state sits apart from the prompt cache**

Code execution on the Claude API has one caching consideration of its own: its container state is independent of the prompt cache. The prompt cache covers a request prefix made of `tools`, `system` and `messages`, and the container's state is a separate matter from that prefix. The tool's results do still take part in caching. Because code execution is a server tool, a request containing at least one `cache_control` marker gets an automatic breakpoint on the result, always with the default 5-minute TTL, before the agentic loop runs its next iteration.